**Q: Am I right that the "Agents that remember" workshop turns on the memory store and Dreaming together from the start?**

No. The Code with Claude 2026 workshop "Agents that remember" begins with neither. It starts with a Managed Agent that is visibly amnesiac across sessions and then layers in memory primitives one at a time. A memory store comes first and gives the agent cross-session persistence. The Dreaming Service comes after it, so that the agent improves from its own transcripts. The workshop states its goal for participants this way: "You'll leave knowing exactly which lever to reach for when your own agent forgets."